**Q: I pasted my Claude API key straight into a script because it was quicker. Does that matter if the script runs?**

It can come back as an authentication failure. A key written into source code can leak, and the error associated with a leaked key is a 401 `authentication_error`. That status isn't retryable, so repeating the call won't clear it. Take the key out of the code and supply it through an environment variable. The one to set for the Claude API is `ANTHROPIC_API_KEY`:

```bash
export ANTHROPIC_API_KEY="your-api-key"
```